**Suppose a new MCP feature turns out to be broken after hard freeze and there's no safe fix in time. Does the release manager just pull it, or does the release get delayed?**

SEP-3398, the Model Context Protocol (MCP) process proposal accepted on 2026-10-14, allows removal, but not on the release manager's say alone. Removing the affected new feature and its dependent changes also requires a qualifying emergency, meaning a critical security vulnerability or a release-blocking correctness or interoperability defect, and approval through the same full Core Maintainer vote that governs other changes after hard freeze, which begins 1 month before release. The release is not delayed: the remaining specification proceeds on schedule.